The lbo-model skill, Anthropic's skill for LBO (Leveraged Buyout) templates in the anthropics/financial-services repository, warns about a merged-cell pitfall in Office JS. Calling `.merge()` and then setting `.values` on the merged range throws `InvalidArgument`, because the range still reports its original dimensions. The skill's fix is to write the value to the top-left cell alone, and only then merge and format the full range:

```js
ws.getRange("A7").values = [["SOURCES & USES"]]
ws.getRange("A7:F7").merge();
ws.getRange("A7:F7").format.fill.color = "#1F4E79";
```